When should a capture app start and stop listening? Kwame faces that question while building a tool for a webinar team whose presenters begin sharing, pause, resume and finally stop. The Zoom plugin's raw-data screen-share example for the Zoom Video SDK on Windows (`anthropics/knowledge-work-plugins`) makes the decision in `onUserShareStatusChanged`. It reads `pShareAction->getShareStatus()`, subscribes to the share pipe on a start or resume, and unsubscribes on a stop.

```cpp
ZoomVideoSDKShareStatus status = pShareAction->getShareStatus();

if (status == ZoomVideoSDKShareStatus_Start ||
    status == ZoomVideoSDKShareStatus_Resume)
{
    SubscribeToShareRawData(pShareAction);
}
else if (status == ZoomVideoSDKShareStatus_Stop)
{
    UnsubscribeFromShareRawData(pShareAction);
}
```

The two helpers are the example's own private methods around the raw data pipe, which delivers frames to app code. Its subscribe helper skips a share action that is already subscribed, so a resume does not create a second subscription for Kwame.